Duplicate records pile up in a public library's catalog, and the Go job that merges them runs on a Claude model released before the 4.6 generation. The maintainer wants the model to reason a little about each pair and plans to allow it 500 tokens for that.

On older models, the Anthropic Go SDK enables thinking, Claude's internal reasoning, with `anthropic.ThinkingConfigParamOfEnabled(N)`. `N` is a token budget with two limits: at least 1024, and less than `MaxTokens`. A budget of 500 is under the minimum, so 1024 is the smallest valid choice:

```go
params := anthropic.MessageNewParams{
    Model:     olderModelID,
    MaxTokens: 4000,
    Thinking:  anthropic.ThinkingConfigParamOfEnabled(1024),
    Messages: []anthropic.MessageParam{
        anthropic.NewUserMessage(anthropic.NewTextBlock(recordPair)),
    },
}
```

An upgrade changes this line. The helper is deprecated on Opus 4.6 and Sonnet 4.6, and it returns a 400 on Opus 4.7+, Sonnet 5+, and Fable / Mythos 5/5.1/5.2, which use adaptive thinking.